The Zoom Probe SDK lifecycle has five steps in the workflow set out by the probe-sdk skill of the Zoom plugin for Claude. In order, they are:

1. Initialize
2. Permissions and devices
3. Targeted diagnostics
4. Comprehensive diagnostics
5. Tear-down and cleanup

The Probe SDK checks whether a user, device and network can support an acceptable experience before real-time media starts, and these steps cover that check from setup to cleanup.